Claude Code's `/ship` command may ask for a token in one of two ways while you connect a self-hosted GitLab or Bitbucket Data Center server in the CLI. If a dialog appears, create a token and paste it into that dialog. If `/ship` prints steps for creating and saving a token, carry them out in another terminal, wait until Claude's review finishes, and then retype the same `/ship` command. The server receives that token, so connect only one you trust.